Where the Claude API version goes depends on the platform. The Microsoft Foundry example sends `2026-10-21` in the hyphenated `anthropic-version` header. The Google Cloud (Google managed) example, which posts to a `:rawPredict` URL on `aiplatform.googleapis.com`, places the same value inside the JSON payload instead. The key used there has an underscore rather than a hyphen:

```json
"anthropic_version": "2026-10-21"
```